**My little Agent SDK app runs with `permission_mode="default"` and tool calls keep getting denied. I figured "default" would let ordinary things through. What's going on?**

In the Claude Agent SDK, `default` mode approves nothing on the strength of the mode alone. When a call needs approval and no allow rule matches it, the call goes to `canUseTool`, the callback your app supplies to decide on such calls. Claude Code denies a call needing approval unless one of four things approves it:

- an allow rule
- a hook
- the `canUseTool` callback
- a permission prompt tool

If your app provides none of these for a given call, denial is the expected result. Add an allow rule for the tools you trust, or handle those calls in a `canUseTool` callback.